**Questions and answers: "listen first" and CrossBeam**

*What is the "listen first" method?*
A Code with Claude session description on claude.com uses the name "listen first" for a method of knowing what to build. It concerns the choice of features for a product, and the session illustrates it with CrossBeam.

*What is CrossBeam?*
CrossBeam is an AI permit review system. The session description reports that it reached production city pilots.

*How did the method show up in the product?*
According to the description, each of CrossBeam's features leads back to a conversation with a domain expert, meaning someone who knows the relevant field in depth. Those conversations were recorded. The description makes this claim for all of the features, with no exceptions stated.

*Who took CrossBeam to the city pilots?*
A personal injury lawyer did, by the session's account. The description says that the lawyer had "zero coding background."

*In what order did events happen?*
The description gives two steps. First, the lawyer won the Claude Code Global hackathon. Then the lawyer took CrossBeam to production pilots with cities.

*Whose account is this?*
The hackathon win, the city pilots and the link between features and recorded expert conversations are all claims made in the Code with Claude session description on claude.com.